A product manager asks for a Zoom meeting summarizer that receives both the sound and the written text of what people say. The developer has to express that wish as one number when the app connects.

That number is `media_type` in the Zoom RTMS handshake. The troubleshooting guide in the partner-built Zoom Plugin for Claude (GitHub repository anthropics/knowledge-work-plugins) treats it as a bitmask, a single value that combines several flags. AUDIO is 1, VIDEO is 2 and DESKSHARE (screen share) is 4. The guide shows these values:

```javascript
media_type: 1   // Just audio
media_type: 4   // Just screen share
media_type: 5   // Audio + screen share
media_type: 9   // Audio + Transcript
media_type: 32  // All media
```

For the summarizer, `media_type: 9` requests audio plus transcript. A wrong value is the guide's likely cause when no data is received.